`/scaffold-commerce-agent` asks questions before it builds anything. This command from the Claude for commerce plugin for Claude Code opens with an interview about your stack and then plays the plan back to you. Scaffolding comes last, and the result can be a shopping agent, a merchant agent, or both. The scaffold sits on the reference packages of Claude for commerce, Anthropic's open-source blueprint, in which the shopping agent serves customers and the merchant agent serves the people running the store.